Deciding between resending and escalating a refused delete in the Claude Compliance API comes down to one value in the response. This applies to projects in the new projects experience and their files, where the refusal is a 403 of type `permission_error`. A different key fixes one case: a Compliance Access Key covering just the project's organization clears `organization_requires_own_api_key`. The other case, `organization_compliance_restricted`, should not be retried, and your Anthropic representative is the contact when removal is necessary. Either code is found at `error.details.error_code`.